Financial accounts, medical information and other people's personal data are kinds of sensitive information that Anthropic strongly advises keeping out of Claude's browser work, whether the task is to manage that information or to take actions involving it. Switching from one browser to the other doesn't lift the warning. It covers both ways that Claude Cowork uses the web: Claude in Chrome, the extension for the user's own Chrome, and the built-in browser in Claude Desktop.